**Reference card: monday.com's agents for the executive office and for competitive intelligence**

monday.com launched its rebuilt, Claude-based product experience in May 2026, and a claude.com article dated August 20, 2026 reported more than 5 million customer interactions with agents on the platform since then. The same article lists agent teams that monday has mapped to common workflows. This card covers two of them.

**Executive Office: "Chief of Staff as a Service"**

- The *Operator Agent* books meetings, preps briefings, converts decisions into tracked tasks, and monitors priorities.
- The *Org Health Agent* scans for three things: revenue risks, cost leaks, and failing initiatives.
- The *Strategy Consultant Agent* identifies growth opportunities and generates action plans.

**Marketing: competitive intelligence**

- The *Competitive Intelligence Agent* monitors competitors. It detects signals, categorizes them, and sends both alerts and weekly briefings.
- The *Battlecard Agent* updates battlecards on approved signals and notifies sales immediately.

**Points that are easy to confuse**

Briefings appear in both teams. The Operator Agent preps briefings as part of its chief-of-staff work, whereas the weekly briefings come from the Competitive Intelligence Agent.

The condition on the Battlecard Agent matters: its updates are made on signals that have been approved.

Within the executive office, the Org Health Agent looks for problems, and the Strategy Consultant Agent looks for growth opportunities. Action plans are listed under the Strategy Consultant Agent, while tracked tasks are listed under the Operator Agent.